Before leaving for a conference, Ines wants tests written for a billing feature. The feature sits in her last three commits, all still on her laptop. Her GitHub repo has the Claude GitHub App installed. Her plan is to start a Claude Code cloud session from the terminal, shut the lid, and go.

Half of that plan works. A cloud session runs in a cloud VM, so it keeps going with the laptop closed. But the VM clones the GitHub remote at her current branch, and her three unpushed commits aren't there. Claude can't see the billing code and so can't write tests for it.

The fix takes a minute. Ines runs `git status`, pushes the three commits, and then starts the session with `claude --cloud` followed by a description of the tests she wants.